Lucía is setting up the self-hosted Agent Proxy for her startup's Claude Code sessions. She wonders whether it needs Google Cloud access at all, and whether she could just lend it her own login to save time.

The proxy needs a Google Cloud identity in two cases only: when its secrets file reads Google Cloud Secret Manager, or when the file adds Google Cloud tokens to sessions' requests. The secrets file is the proxy's list of entries for the credentials it adds to requests. If neither case applies, she can skip the Google Cloud setup.

Her team keeps an API token in Secret Manager, so the first case applies. Her personal sign-in is the wrong identity, and the proxy should get a service account instead. It finds that account the same way Google Cloud's Application Default Credentials do.